Dorota runs a small translation bureau and has built an agent on Claude to help with recurring clients. Her complaint is that every new conversation starts blank, so on Monday she explains again what she explained on Friday. She wants something that lets the agent carry knowledge from one session into the next.

The Claude marketplace has a listing aimed at this problem: Mem0, at claude.com/marketplace/plugins/mem0. Its tagline reads "Persistent memory for AI agents & assistants". Persistent here means that what is stored outlasts the session in which it was stored. According to the listing, connecting Mem0 to Claude gives an agent persistent memory across sessions. To make the connection, Dorota opens the listing page and uses its "Add to Claude" link, which opens in a new tab.